Six months after a job shipped, a controller sees that its price fell between the first and second versions of the quote. The customer wants to reorder, and he needs to know what caused the drop before anyone offers that price again.

Anthropic's Claude for Manufacturing plugin plans for this moment in its `quote-build` skill. Each quote revision gets a change record, and the skill calls the "Why it changed" entry the one that matters. It holds the reason, not just the delta.

The skill lists three possible causes of a price drop: the quantity went up, a material price was re-checked and had fallen, or somebody gave away four points of margin to win the job. In its words, "Those are three completely different facts and only one of them is repeatable." The recorded reason tells the controller which case he has.